After a product demo, marketing analyst Giulia pulled the participant list through the Zoom API and found that many outside guests had no email address. The API Architecture guide in the Zoom plugin's rest-api skill explains that external participants' emails are shown only under certain conditions. The first is that the participant entered their email during registration. The second is that the host provided the email through a calendar integration, an authentication exception, or a breakout room assignment. The third is that a CSV was imported for webinar panelists or attendees. Guests who meet none of these conditions appear without an address. For the next demo, Giulia could have guests register with their email, or, for a webinar, import a CSV of attendees.